A handler that expects `messages` and `model` on every Inference hooks request will find both missing when the request concerns an upload; a `file` object is present instead. The accompanying `session_id` is simply what the app supplied, or `null` without a session, and it establishes neither that the conversation is real nor that the member owns it. Keep it out of policy rules. This shape is the file frame, sent to Claude Enterprise organizations that have the beta **Check files** setting on.